Two colleagues at a logistics firm compare bad results. One got a wrong fix after a thorough attempt with everything relevant provided; the other got a code cleanup that stopped halfway with the tests never run. They wonder whether the remedy is the same. Lydia Hallie's July 7, 2026 article on Claude Code says it is not. If Claude had all the pertinent context, clearly tried and still got it wrong, that is a signal to pick a more capable model. If Claude got it wrong by skipping a file, not running the tests or bailing on a refactor partway through, the fix is a higher effort level, the setting that controls how much work Claude does on a request. The first colleague changes the model, and the second raises effort.